**If I delete our compliance key, it keeps working for a little while so I can swap it out, right? And won't it expire eventually anyway?**

Neither assumption holds for the Claude Compliance API. Deletion of a Compliance Access Key (created in claude.ai) or a Console Admin API key (created in the Claude Console) applies from the very next request, with no grace period. An integration still using the deleted key loses access at that point, so get the replacement deployed and verified first unless the key has leaked.

As for expiry, Compliance Access Keys have none of their own. A key you no longer want has to be deleted, which you do in the **Keys** section of claude.ai's API settings page.